Thousands of prompts pass through a furniture store's shopping assistant each day, yet its developer finds no matching entries in the record of Anthropic's access to the workspace. He wonders whether safety checks are running at all.

They are, provided that the Claude Platform workspace uses Anthropic-managed storage or Enterprise Frontier Safeguards. In every such workspace, Anthropic's automated safety monitoring systems check prompts and responses for misuse. Workspaces on Legacy Zero Data Retention (ZDR) are the exception: the monitoring doesn't run on them.

The missing entries are expected. The check is fully automated, so no person sees the content at this step, and it produces no `anthropic_access` event. That event type belongs to Access Transparency, which records the times when someone at Anthropic views the data, where Access Transparency covers the access. Counting those events therefore says nothing about how much traffic was checked.